Local validation, the schema check that the Claude Java SDK performs without sending a request, has a limit where constraints are concerned. It confirms that a structured outputs class uses no unsupported constraint keyword. It does not examine the values given to those keywords. An unsupported `"format"` value, for instance, might get through the local check and then cause an error when the API validates the schema remotely.